Dmitri is wiring an agent into a property management company's maintenance portal. He needs to send input into a running session, look up what has happened in it, and follow it as a stream.

The Claude Managed Agents beta Sessions API covers these with three event endpoints:

```
GET  /v1/sessions/{session_id}/events          List Events
POST /v1/sessions/{session_id}/events          Send Events
GET  /v1/sessions/{session_id}/events/stream   Stream Events
```

List Events and Send Events share one path and differ only in method: `GET` lists the session's events and `POST` sends events to it. Stream Events uses `GET` on the same path with `/stream` added. Dmitri replaces `{session_id}` with his session's ID, posts a tenant's request with Send Events, and follows the session with Stream Events.